**My new infrastructure-as-code config describes an issuer that someone already made in the Claude Console. Should the first run just create it?**

Import it rather than creating it again. Issuers, service accounts, and rules for Workload Identity Federation (WIF) that came from the Console's **Connect workload** wizard already exist in your organization. List them through the Admin API with an `org:admin` OAuth token, then import them into your infrastructure-as-code state. This Python SDK snippet gathers the IDs:

```python
import anthropic

client = anthropic.Anthropic()

for issuer in client.organization.federation.issuers.list(limit=20):
    print(issuer.id, issuer.name)

for account in client.organization.service_accounts.list(limit=20):
    print(account.id, account.name)
```

Rules come from `client.organization.federation.rules.list(...)`, optionally filtered with `issuer_id`. Issuer IDs start with `fdis_`, service accounts with `svac_`, and rules with `fdrl_`.